A skeptical colleague challenges the builder of an invoice-template generator: prove that the agent's commands are not touching the laptop directly. A one-line message settles it.

Self-hosted Claude Managed Agents on the Docker Compose development stack runs each session in a sandbox container of its own. Chatting with her `claude-opus-5-6` agent, which has the built-in tools, through `ant beta:sessions connect "$SESSION_ID"`, she sends:

```text
Run `hostname` with the bash tool and tell me the output.
```

The reply contains a hostname beginning with `cma-sandbox-`. That is the name of the container that ran the command, confirming that the tool ran in a sandbox and not on her machine. With the chat still open, she checks from her `docker compose` terminal:

```bash
docker ps --filter label=cma-server.sandbox
```

The same container shows up in the list. It exits about a minute after a turn ends, so she looks promptly.